**Printing Claude's structured reply as indented JSON from Rust**

To inspect what came back from a raw-schema request, a Rust program needs the reply as data and a readable way to display it. With structured outputs, Claude's response follows the JSON schema included in the request, so it fits into a `serde_json::Value`. Formatting that value with `:#` spreads it over indented lines.

```rust
use serde_json::Value;

let response = client.messages().create(params).await?;
let result: Value = response.parse_output()?;
println!("{result:#}");
```

Here `params` is the request that carries the schema. The Claude Rust SDK method that converts the awaited response into the value is `parse_output()`.